**Under 60 words, one correction**

A prospective customer who reads a public exchange between a business and an unhappy reviewer is judging how that business behaves when provoked. A rebuttal citing records and policy can be accurate and still put that person off. The alternative is a reply of fewer than 60 words that fixes a single factual point, gives a genuine way to get in touch, and ends there. Claude receives this guidance from review-reputation, a skill in Anthropic's Small Business plugin.